A team that reaches Claude through Amazon Bedrock, Microsoft Foundry, Claude Models on Google Cloud (Google managed), the Claude API, or a gateway of its own can run customer-facing shopping agents and store-facing merchant agents on that route. Within Claude for commerce, the open-source blueprint that implements both agents, the two runtimes supporting all five routes are the one built on the Messages API and the one built on the Claude Agent SDK.